An engineering manager is writing a short note to his team about an add-on that would let Claude Code work with their hosted repositories. A colleague has asked whether many other people have installed it, and he wants an exact figure for the note.

The Claude marketplace listing for the GitHub plugin showed 319,381 installs. That number is a count of installs as the listing displayed it, so his note should attribute it to the listing and call it an install count. The same listing describes what was being installed: the official GitHub MCP server for repository management, which connects Claude Code directly to GitHub's platform for creating issues, managing pull requests, reviewing code and searching repositories. It also carries a "View source" entry for the plugin's source.